**Decision guide: picking a credential type for a Claude Tag custom connector**

In Claude Tag, a connector gives Claude its own credential for a tool so that it can act in that tool from Slack channels. The **Add a connector** list shows common services only, but any app with an API can be connected. An admin opens the **Add a connector** dialog, selects **Custom connector** at the bottom of the list, and picks the **Credential type** that matches how the service authenticates.

*Does the service take a key, token or login?*
- Choose **Bearer** for API keys and OAuth bearer tokens. It fits most SaaS REST APIs.
- Choose **Basic** for HTTP Basic authentication.
- Choose **Body parameter** when the API expects the token in the request body or query string instead of a header.

*Is it a cloud provider service?*
- **AWS SigV4** signs requests to AWS service endpoints with an access key pair.
- **GCP access token (with Service Account Key)** reaches Google Cloud APIs through a service-account JSON key. Google Workspace services like Drive and Calendar use it too.
- **GCP IAP (with Service Account Key)** is for Google Cloud services behind Identity-Aware Proxy.

*Is it server-to-server OAuth?*
- Two types cover this case: **OAuth 2.0 JWT bearer** and **OAuth 2.0 client credentials**. Salesforce uses client credentials.

*Should Claude act as an account that an admin signs in to?*
- With **MCP Connector**, an admin signs in once and the agent acts as that account. The picker offers a fixed set of providers plus the remote MCP connectors that the organization has added on claude.ai, and those can use fixed headers instead of a sign-in. This type can't connect other OAuth APIs.